On a Mac running a macOS version older than 13.3, the way to reach Claude in Outlook is through Outlook on the web, opened in a current browser. That is because the Claude for Outlook add-in requires macOS 13.3 or later, along with a Microsoft 365 subscription, to run in Outlook on Mac. Windows users with a Microsoft 365 subscription can run the add-in in either classic Outlook or new Outlook.